**The default browser and blocked Claude for Government sign-ins**

Claude Desktop hands sign-in to whichever browser is the computer's default, which matters when an agency restricts the browsers or devices that may sign in. If a Claude for Government user is refused on Microsoft's "You cannot access this right now" page, the identity team should look up the failed attempt in the identity provider's sign-in logs. The user can then retry from a permitted browser or device, or the rule behind the refusal, a Microsoft Entra ID Conditional Access policy, can be adjusted.